An administrator at a video game studio is tidying up the settings of the Claude Platform organization behind its player-support bot. The studio reads Anthropic's misuse reports only as files in its own cloud bucket, so he plans to switch off an API that no one calls.

If that is the Compliance API, it should stay on. With Enterprise Frontier Safeguards (beta), the reports are Safety Cases, and on platforms that have the Safety Cases API the Compliance API is meant to remain on even for a customer that uses only files.

Turning it off has effects that include these two. Any workspace without a Case bucket, the customer-owned bucket for readable Safety Cases and Transcripts, receives no Safety Cases while it is off. On Claude Platform, a request sent during that period also has no Transcript, either in the Case bucket or through the Safety Cases API.